A department head sends every worksheet through the staff-room copier. She has seen handouts where red meant one thing and blue another, and the copies left students guessing.

The output contract of the `k12-lesson-differentiation` skill, in Anthropic's `anthropics/k12-teacher-skills` repository, plans for that situation. The skill adapts a lesson into below, at and above proficiency-level versions, and the contract holds the hard requirements for the content of the documents that Claude makes. Its accessibility rule starts from the assumption that the pages get photocopied.

Because of that, meaning must live in the words and never in color, position or decoration alone. Color is not banned. The contract says that "color is welcome, just never the only carrier of meaning." A worksheet for her department can therefore use color, provided that whatever the color conveys is also written out in words on the page.